"It says Bedrock supports this, so we're covered," writes a product manager scoping a warehouse-inventory assistant. His plan names Claude Mythos 5.2 on Amazon Bedrock, and every capability in it was ticked off against a general list of what Claude can do on Bedrock.

The ticks answer the wrong question. General Bedrock availability doesn't settle what Claude Mythos 5.2 or Claude Fable 5.2 supports there, since Bedrock serves these two models on the `bedrock-runtime` endpoint only. The documentation page for that endpoint lists what it lacks, and each planned capability needs to be compared with that list.

Automatic prompt caching is a separate case with a known answer. It is generally available on Bedrock overall, yet a top-level `cache_control` returns a 400 on `bedrock-runtime`, where explicit cache breakpoints are the method to use.